**What does Square's settlement data look like when Claude reconciles it for month end in the Small Business plugin?**

Square calls its settlements Payouts, and each payout covers 1–2 business days of sales, according to the settlements reference in the month-end-prep skill of Anthropic's Small Business plugin. The reference lists four key fields from the Square Payouts API:

- `id` is the payout ID.
- `arrived_at` is the date the funds landed in the bank account.
- `amount_money.amount` is the net payout in cents, with Square's fees already subtracted.
- `status` is the payout's state, and only `PAID` is used for reconciliation.

Payouts with any status other than `PAID` are left out of the matching against QuickBooks deposits.